An airport kiosk collects a sentence of feedback from travelers and must pick a thank-you or an apology screen right away. The developer reused a request template from the company's report generator, with `claude-opus-5-6` and `max_tokens=16000`, which is sized for far bigger work than a one-word verdict.

A simple, speed-critical call in the Claude API's Python SDK can change three settings. The model becomes `claude-haiku-5-5`, at $0.10 input and $0.50 output per 1M tokens. The output limit `max_tokens` drops to 1024. The effort level is set to low through `output_config`.

```python
import anthropic

client = anthropic.Anthropic()

verdict = client.messages.create(
    model="claude-haiku-5-5",
    max_tokens=1024,
    output_config={"effort": "low"},
    messages=[{"role": "user", "content": "Classify this as positive or negative: security line was quick"}],
)
```

`claude-haiku-5-5` is intended only for simple tasks like this, so the report generator keeps its Opus template.